Entity-level controls can mitigate but typically cannot replace process-level controls, according to the `audit-support` skill in Anthropic's finance plugin (`anthropics/knowledge-work-plugins` repository). The skill uses the term for broad controls that operate at the organizational level and affect multiple processes, such as audit committee oversight, the internal audit function or an ethics hotline. It makes this point in its SOX 404 guidance on the significance of entity-level controls, and it does not provide audit or legal advice.